`server_tool_use` and `advisor_tool_result` normally appear as a pair in the assistant content when the Claude API's advisor tool (beta) runs. The first records that the executor model, which does the task, asked for guidance. The second carries the advisor model's answer. If only the first block is present, the call is pending. The advisor tool has to remain in `tools` until that call runs. A resume request without it is rejected with a 400 `invalid_request_error`, because no tool definition exists for the pending block to run against.